Turning on file checkpointing in the Claude Agent SDK is not enough to receive checkpoint UUIDs. Those UUIDs come from the user messages of prompts that start a turn, and getting them in the response stream requires one more setting. Python passes it through `extra_args` and TypeScript through `extraArgs`; in both languages the argument is named `replay-user-messages`.

```python
extra_args={"replay-user-messages": None}
```

```typescript
extraArgs: { 'replay-user-messages': null }
```